Fresh from upgrading the Python client behind a wedding seating planner, a developer opens the request logs and finds them stamped with a date from 2023. She wonders whether the install failed and the old client is still running.

That date is expected after a move to the 1.x line of `anthropic`, the Python SDK for the Claude API. The SDK sends a dated API version with its requests, and the date depends on the SDK's major version: 1.x sends `2023-06-01`, and 2.x sends `2026-10-21`. Seeing `2023-06-01` is therefore consistent with a working 1.x install. To settle which release is running, she can print it from the project's environment:

```bash
python -c "import anthropic; print(anthropic.__version__)"
```

If she wants requests to carry `2026-10-21`, that comes with 2.x, which is reached through an API version migration, a different job from the 0.x to 1.x upgrade.